"But I'm the admin," writes a customer of a genealogy research assistant, attaching a description of an approval page with nothing to choose. The role is right, so the developer needs other explanations.

In linked billing, a Claude Platform beta, the approval page can lack an organization for three reasons beyond a missing Admin or Billing role. Returning to the app then yields `access_denied`.

1. The app is live, and the person's only organization is the one that owns it.
2. Every organization the person has is of a kind that isn't eligible to link.
3. The user profile (the app's record for that customer) sent in the request is linked to an organization the person can't approve for. This case can surface as `user_profile_already_linked` instead.

Asking which Claude account they signed in with, and checking whether the sent profile is already linked, narrows it down.